`call_tool` is the asynchronous method on `Client` in the Model Context Protocol (MCP) Python SDK, version 2.4.0 or higher, that runs a tool on the connected server. It takes the tool's name and its input, and it validates the result against the declared schema. When Claude asks for a tool through a `tool_use` block in a Messages API response, that block's `name` and `input` are passed as the two arguments.

```python
result = await self.client.call_tool(tool_use.name, tool_use.input)
```